Mixing eligible and ineligible customers in a single stream of Claude requests doesn't work if you want to give some of them zero data retention (ZDR). On the models your Platform Zero Data Retention terms cover, anyone who isn't eligible has to stay on standard data retention. You handle this by routing: eligible customers ("end customers") go through a workspace that has ZDR, and the rest go through their own workspace set to 30-day retention. Anthropic calls this step separating eligible traffic.